**Login settings open, organization name locked**

After a rebrand, IT administrator Sven tries to change his company's name in Claude. He can edit single sign-on on the Organization and access page, so he assumes that something is broken when he can't rename the organization.

Nothing is broken. His Claude Enterprise custom role has the Identity & Access admin permission, which unlocks only part of that page, at View or Manage:

- single sign-on (SSO/SAML, group mappings, provisioning)
- verified domains and domain memberships
- IP allowlist
- session settings
- restrict organization creation
- organization merger requests

Other sections of the page, like the organization name, default capability settings, and the organization-wide system prompt, still require the Owner role. Sven's "Can manage" level doesn't extend to them, so he asks an Owner to make the change.